An Owner at an organization with the HIPAA configuration plans to give most staff unified Claude, under which tasks started in a conversation run in the cloud. The finance team wants to keep running its tasks on its own computers as it does today.

Custom roles handle this. To keep members on Cowork (local mode), meaning Cowork sessions that run locally in Claude Desktop, set each member's role to **Custom**. Then check every custom role that member has: each one must include Cowork and leave out **Chat and Cowork unified**. A role set to **All capabilities** or **All generally available** includes **Chat and Cowork unified**, so neither works for these members. When the Owner turns on the **Chat and Cowork unified** toggle, the finance team's roles must also be cleared from the list of roles that opens, before confirming.